Suppose an administrator wants to see how single sign-on, directory sync and other security controls stand for an organization right now. Claude Platform's Compliance API evaluates them at request time and sends back an entry for most of them, though some controls have no entry. The call that does this is the Security posture results endpoint, reached by sending `GET` to `https://api.anthropic.com/v1/compliance/organizations/{organization_id}/security_posture` with the organization's identifier in the path.